Enterprise Frontier Safeguards (EFS), the beta Zero Data Retention offering for eligible organizations using Claude's most capable models, can be limited to part of an organization's Claude Platform traffic by using separate workspaces. EFS applies to every request in a workspace once it has taken effect there. Traffic that should be under EFS therefore goes to a workspace configured for it, and the remaining traffic goes to a different workspace.